`EnvironmentWorker.run()` (Go: `Run()`) serves a self-hosted Claude Managed Agents (beta) environment indefinitely, taking sessions as they arrive. Its sibling `handle_item()` (TypeScript: `handleItem()`; Go: `HandleItem()`) serves one work item that `ant beta:worker poll --on-work` or your own poller has claimed, and returns once the worker finishes with that session. It accepts `work_id`, `session_id`, `environment_id` and `work_secret` (TypeScript: `workId`, `sessionId`, `environmentId`, `workSecret`; Go: `WorkID`, `SessionID`, `EnvironmentID`, `WorkSecret`). Any value you omit is read from the corresponding `ANTHROPIC_*` environment variable.